**Editing a `SKILL.md` for Code Review affects Claude Code too**

A `SKILL.md` included from `REVIEW.md` is the same file that the skill uses in Claude Code. Code Review doesn't run its `!` commands, leaves `$ARGUMENTS` as written, and sees links only as plain text or placeholders, which invites edits. Changing the `!` commands, `$ARGUMENTS`, or links also changes how the skill works in Claude Code. If a team relies on them, copy the guidance into a file beside `REVIEW.md` and include that file in place of the skill.